# Review comments on an onboarding note about Ask Claude (Claude for Government)

A colleague drafted a note introducing new administrators to Ask Claude, the question panel in the Claude for Government admin portal. Three of its sentences need correction.

> "Tenant administrators have to switch to the tenant view before Claude knows about their other organizations."

The extra context follows the role and applies in either view. Whether a tenant administrator is in the organization admin view or the tenant view, Claude is also given their organizations' names, the tenant's saved settings, and the settings of other organizations where those depart from the tenant's. Suggested wording: "If you administer the tenant, you can ask about your other organizations from either view."

> "Name any organization in your question and Claude will look it up."

This overstates the reach. A question can't aim Claude at an organization that the asker doesn't administer, and it can't aim Claude at a different tenant. An owner who administers only one organization won't get data about a neighboring one by mentioning it.

> "Refresh the page whenever you like, and your conversation will still be there."

The opposite is true. The browser tab is what holds the conversation, and it does so only until the page is reloaded or the administrator clicks **Start over**. The note should tell readers to avoid reloading in the middle of an exchange that they still need, and to use **Start over** when they want to clear it.